**Decision guide: where and how to use Claude Docs**

Claude Docs lets you write shared, living documents with Claude. Three questions settle how to begin.

**Is it on for your plan?** Free, Pro, Max, Ultra, Team, and Enterprise plans all include it, and it is on by default. The exception is timing on Enterprise, where it turns on by default on October 15, 2026. An Enterprise owner can enable it before that date in Organization settings > Artifacts.

**Where are you working?**

| Situation | Choice |
|---|---|
| You are in a conversation in Claude on web or desktop. | Ask for the doc, start the request with /docs, or select "Output" then "Docs" from the message box. |
| You would like to begin from a template. | Open the Artifacts tab, click "New" in the top right if no templates show, choose a Docs template, and describe the doc. |
| You are in a Claude Code session. | Ask Claude to turn the session into a spec, runbook, or readout. Desktop opens it in the side panel, and the terminal gives a link to the web. |
| You are in the Claude app for iOS or Android. | Ask in any conversation and check back later. You can view the doc full screen from the Artifacts tab and edit it. |

**Who should make the next change?** To do it yourself, click into the doc and type. There is no need to wait for Claude to finish, since nothing is locked, and edits save automatically and appear in real time for everyone with the doc open. To hand it off, ask in the conversation, and Claude edits the doc and tells you what changed.